Expecting company names, a developer at a wine-label copywriting tool runs a snippet and gets one line holding an ID, a number and a long hash. She was trying to learn whether a vineyard, served Claude through Amazon Bedrock, may keep retained conversations in its own storage.

That output is correct for the Enterprise Frontier Safeguards (EFS) eligibility check, which works as it does on Claude Platform. The Python SDK's beta call identifies Anthropic's newest eligibility list:

```python
import anthropic

client = anthropic.Anthropic()

page = client.beta.user_profiles.eligibility_lists.list(
    policy="efs_edc_20261119",
    limit=1,
)

for version in page.data:
    print(version.id, version.file.size_bytes, version.file.sha256)
```

The ID starts with `elst_`. Next she downloads the list to her company's own systems and searches there for the vineyard. Her Anthropic account team has a script for the lookup. If the vineyard isn't on the list, that same team is the one to ask.